**Has Anthropic published sample code for locking down API traffic from a self-hosted sandbox? I learn faster from a repo.**

Yes: look at the NVIDIA OpenShell sandbox example. It lives in the `anthropics/claude-quickstarts` repository on GitHub, under `managed-agents/self-hosted-sandboxes/openshell`.

It is Anthropic's example of preventing a self-hosted Claude Managed Agents (beta) sandbox from sending data out through `api.anthropic.com`. The risk is that sandbox code calls the API with its own Developer API key and uses features that contact other servers, such as the MCP connector. The remedy is a proxy outside each sandbox that forwards only that session's API calls, with all other routes to the API blocked. The example uses a spawn script, meaning a script that the `ant` CLI's poller calls to launch a sandbox for each claimed work item.